Brief text for the PagerDuty UI goes in `summary`, the hostname or system identifier goes in `source`, and arbitrary JSON goes in `custom_details`. Alongside them an alert event can state `severity`, `timestamp`, `component` (for example `database`), `group` (for example `prod-us-east`) and `class` (for example `high_latency`). The claude-tag-plugins `pagerduty-api` skill places all of these fields inside one object of the Events API v2 `/v2/enqueue` body, named `payload`.

```json
"payload": {
  "component": "database",
  "group": "prod-us-east",
  "class": "high_latency"
}
```